A gift-suggestion app has Claude describe presents to the person who will receive them, and prices would spoil the surprise. Asking in the prompt for prices to be ignored still leaves them in the text Claude reads.

With the browser toolset in the Anthropic TypeScript SDK (beta), the driver can remove them first. This method goes in a subclass of the app's driver class:

```typescript
protected override async execute(
  ctx: BetaToolsetCallContext,
  name: BetaBrowserMemberName,
  input: BetaBrowserMemberInput
) {
  const result = await super.execute(ctx, name, input);
  return name === "get_page_text" ? redact(result as string) : result;
}
```

Code after `super.execute` receives the result and can change it. `redact` is the developer's own function, here one that strips prices, and it touches only `get_page_text` results. Because the override makes the SDK count all members (browser actions) as implemented, any the driver can't serve must be disabled in `configs`.